"Native Meeting SDK Multi-Platform Delivery," the Zoom plugin for Claude's partner-built flow for shipping one embedded meeting capability on Android, iOS, macOS and Unreal, addresses versions in its fourth step. The instruction is: "Maintain a version matrix and run upgrade checks per platform before release." The checks are run separately for each platform, and they take place before the release goes out.